**When I let Claude Code scaffold an Express app, I'd like to dictate the folders. What layout does Anthropic's example use?**

The sample REST API prompt in Anthropic's guide "Scaling agentic coding across your organization" says to "Organize code with clean architecture" and gives this tree:

```
/src
  /controllers    - Request handling logic
  /services       - Business logic layer
  /models         - Data access layer
  /middleware     - Custom middleware (auth, validation, etc.)
  /routes         - API route definitions
  /utils          - Helper functions
  /config         - Configuration files
  /validators     - Input validation schemas
/tests          - Test files mirroring src structure
/docs           - API documentation
/migrations     - Database schema migrations
```

Eight folders sit inside `/src`, separating request handling, business logic and data access. The `/tests`, `/docs` and `/migrations` folders sit alongside `/src`, with `/tests` mirroring its structure.